**Does a restrictive setting wipe users' saved approvals?**

*My plan for Claude Desktop on 3P: set `mcpPersistentAlwaysAllowEnabled` to `false` for a day to clear everyone's Allow for all tasks approvals on plugin tools, then turn it back on. Will that reset them?*

It won't. Administrator settings stop Claude from using saved **Allow for all tasks** approvals for plugin MCP server tools, but they don't delete them. When you lift the setting, Claude uses each saved approval again. The same is true of an `"ask"` or `"blocked"` permission on a tool. The approvals are saved on each user's device, and users remove them under **Plugins**, on the plugin's page.